**Q: I assumed Claude Tag was Firecrawl's first real use of Claude. Was the team not using AI before that?**

That assumption is wrong. Before adopting Claude Tag, Anthropic's agent for team channels, Firecrawl's engineers worked in Claude Code, teammates ran their own Claude chats, and in January the company built a Claude-powered bot for its support system. The trouble was that most of this happened in sessions only one person could see.

Eric Ciarla, Firecrawl's cofounder and Chief Growth Officer, put it like this: “Someone could investigate a problem with AI, but the rest of the team saw only the answer or the pull request they chose to share.” Anthropic's case study adds that whoever picked up the work next had to rebuild the background, assumptions and failed attempts still sitting in the first person's session.